Hannah, a QA tester on a Mac, has Claude Code click through desktop apps for her. After an update in early December 2026, some clicks were refused, and in one app Claude could look but not act. A colleague on Windows noticed that more of his PowerShell commands were being reviewed in auto mode. Both suspected a broken install.

Both behaviors match intended changes in Claude Code 2.1.336 (December 3, 2026). That release updated computer use on macOS to newer safety rules, so more clicks are refused and some apps are view only. Hannah should expect to do certain clicks herself and should plan her test runs around view-only apps.

The same release changed auto mode to review more Bash and PowerShell commands, which explains what her colleague saw.